The `resource.verb` short form is how IAM permissions for Claude Models on Google Cloud (Anthropic managed) are written. In `messages.create`, the resource is `messages` and the verb is `create`. There are 74 documented permissions, and together they authorize 118 routes. Those with the verb `get` or `list` are the read-only ones. A route having a documented permission does not guarantee that it can be used, because some routes might not be available to a particular organization.